A correction made during one conversation can end up as a one-time fix buried in that conversation. To turn corrections into governed organizational knowledge instead, proposed changes can be sent through expert review and versioning. The Claude marketplace listing for WisdomAI says the plugin works this way, and adds that WisdomAI proactively identifies the places where it did not have sufficient context.